An inspector pulls three parts for a first-article recheck, and two of them fail. Filling in the paperwork, he wonders whether the affected quantity is simply two.

According to the `ncr-writeup` skill in Anthropic's Claude for Manufacturing plugin, the answer is not "2." The skill holds that the quantity somebody found is almost never the quantity that is suspect. The question to ask is what else the same cause could have reached. Its starting position for a nonconformance report is that "if the cause could have affected the whole run, the whole run is suspect until proven otherwise." So the inspector treats the two failures as what was found, and treats the rest of the run as suspect whenever the likely cause could have touched it.